**Q: Our developers use lots of plugins, skills and MCP servers with Claude Code. When a request errors out or gets refused, can telemetry show which one it was tied to?**

It can. Both `claude_code.api_error` (logged when an API request to Claude fails) and `claude_code.api_refusal` (logged when a request returns `stop_reason: "refusal"`) include attribution attributes in Claude Code's OpenTelemetry export:

- `agent.name`
- `skill.name`
- `plugin.name`
- `marketplace.name`
- `mcp_server.name`
- `mcp_tool.name`

Group either event by one of these to see which skill, plugin, agent or MCP server a request is attributed to. Their definitions and redaction behavior are the same ones that apply to Claude Code's cost counter metric, so some values may be redacted.